Saved conversations in a home-repair advice app come from three eras: Claude Sonnet 5, Claude Opus 4.8 and, most recently, Claude Opus 5.5. To cut down to one model, the developer plans to resume all of them on Claude Haiku 5.5 and asks which threads keep their earlier reasoning.

Preserved thinking decides this with a model check. Each `thinking` block's `signature` records the model that produced it, and a model reads blocks only from a fixed set of models. Claude Haiku 5.5 reads blocks from Claude Sonnet 5, Claude Opus 4.8, Claude Haiku 4.5 and earlier models. It does not read blocks from Claude Opus 5, Claude Opus 5.5, Claude Sonnet 5.5, or any Claude Fable or Claude Mythos model.

The Claude Sonnet 5 and Claude Opus 4.8 threads therefore keep their reasoning. In the Claude Opus 5.5 threads, that model's blocks are left out of the request.